**Reference card: reading `processed_at` by event type**

All events on a Claude Managed Agents session stream have a `processed_at` field. Its value is an ISO 8601 timestamp that is set when the event finishes processing. For events that your client sends, the pattern you observe depends on the type.

| Event sent by the client | What the stream shows |
|---|---|
| `user.message` | Two sightings: `null` while queued, then a timestamp |
| `user.interrupt` | Two sightings: `null` while queued, then a timestamp |
| `user.interrupt` sent while the session is paused at its budget | Nothing: it is accepted, ignored and never appears |
| `user.define_outcome` | Echoed with the timestamp already filled in |
| `user.custom_tool_result` | Echoed with the timestamp already filled in |
| `user.tool_result` | Echoed with the timestamp already filled in |

"Queued" means that the event is waiting behind earlier ones. Messages and interrupts pass through that phase, and the field is populated once the agent processes them. Both sightings are the same event.

The last three types in the table have no queued phase because they are processed on receipt. An interface that waits for a `null` sighting before it accepts a timestamp will show them as pending indefinitely. When the first sighting already has a value, count the event as acknowledged at once.

The field also matters when a client rebuilds its state from history after losing its connection. While iterating over `client.beta.sessions.events.list(session.id)` in the TypeScript SDK, skip entries that lack the value with `if (!event.processed_at) continue`, and leave them out of any set of seen event IDs. They are still in the queue, and the live stream sends them after processing.